**With idealista in Claude, I can speak my request instead of typing it, and then narrow it down afterwards, right?**

Right on both counts. Once idealista, the property service listed in the Claude marketplace, is connected to Claude, you can ask for properties by voice or by text. You can also refine a search by telling Claude your specific requirements. One request that idealista's listing suggests is "any rooms with a private bathroom and terrace in Florence?", which you could either say aloud or type. After a request like that, you narrow the search by stating what else the property needs to have.